**`option.WithConfigQuiet` (Anthropic Go SDK v2): deprecated**

This option existed to suppress a warning in v1. That warning was logged when a client had competing Claude API credentials, for example `option.WithAPIKey` together with `option.WithProfile`. Version 2, which uses API version `2026-10-21`, no longer logs it, and two credential options passed to `anthropic.NewClient` make every request fail instead. `option.WithConfigQuiet` now does exactly what `option.WithConfig` does.